The anthropics/k12-teacher-skills Code of Conduct, which governs Anthropic's GitHub repository of agent skills for K-12 teachers, names five kinds of unacceptable behavior. The first is harassment, intimidation or discrimination in any form. Next come trolling, insulting or derogatory comments, and personal or political attacks. Public or private harassment has its own entry, as does publishing others' private information without explicit permission. The last entry covers other conduct that could reasonably be considered inappropriate in a professional setting.